An operations engineer at a logistics company is automating changes to the company's Zoom Phone account and has assumed that account policy and account settings fall under one permission. The Zoom plugin for Claude treats them as two resources in its granular scopes reference, the file in anthropics/knowledge-work-plugins that maps Zoom API endpoints to OAuth scopes.

For settings, "Get phone account settings" uses `phone:read:settings:admin` or `phone:read:settings:master`, and "Update phone account settings" uses `phone:update:settings:admin` or `phone:update:settings:master`. For policy, "Get account policy details" uses `phone:read:policy:admin` or `phone:read:policy:master`, and "Update account policy" uses `phone:update:policy:admin` or `phone:update:policy:master`. His automation reads and changes both, so it involves four endpoints and four scopes: read and update on `settings`, and read and update on `policy`.